# Troubleshooting: Update API Key returns 400 or 403

**Symptom.** A request to the Claude API's Update API Key endpoint, `POST /v1/organizations/api_keys/{api_key_id}`, fails with HTTP status 400 or 403 instead of returning an `APIKey` object.

**Where to look.** The status alone does not identify the failure, because each of these statuses is shared by two endpoint-specific codes. The specific code sits in the response body at `error.details.error_code`. If the body was saved to `response.json`, the `jq` command-line tool can extract it:

```bash
jq -r '.error.details.error_code' response.json
```

**Codes that arrive with HTTP 400:**

- `org_api_key_limit_exceeded`
- `workspace_api_key_limit_exceeded`

**Codes that arrive with HTTP 403:**

- `api_key_requester_unconfirmed`
- `sandbox_egress_restricted`

**When none of the four matches.** Any Claude API method can also return the general HTTP errors, and Update API Key is no exception. A failure is therefore not guaranteed to carry one of the codes listed above. In that case, treat it as a general HTTP error and compare the request with what the endpoint accepts. The body takes only two parameters, both optional: `name`, a string of length 1 to 500 or null, and `status`, which is `"active"`, `"archived"`, `"inactive"` or null.

**What to record.** Log the HTTP status together with the value of `error.details.error_code`. A log line that says only "400" cannot distinguish `org_api_key_limit_exceeded` from `workspace_api_key_limit_exceeded`, and one that says only "403" cannot separate `api_key_requester_unconfirmed` from `sandbox_egress_restricted`.